**Can Claude Sonnet fall back to Opus?**

*I figured that when Claude Sonnet 5.6 refuses something, I'd just list an Opus model in `fallbacks`. Is that fine?*

No Opus model is permitted there. A `fallbacks` list can name only permitted fallback models of the requested model, and for Claude Sonnet 5.6 those are `claude-sonnet-5-5` and `claude-sonnet-5`. If you request Claude Sonnet 5.5, the set shrinks to one model, `claude-sonnet-5`. The same sets govern a retry that redeems fallback credit. To reach an Opus model after a Sonnet 5.6 or Sonnet 5.5 refusal, send your own retry with no credit token, since that kind of retry can go to any model.